**Notifying people that an approval is pending**

While Claude works on a task through the Claude Agent SDK, a tool call that needs approval waits until the application's `canUseTool` callback (spelled `can_use_tool` in Python) returns a decision. An application may want to send out a notification during that wait so someone knows a decision is needed. External notifications of this kind are sent with the `PermissionRequest` hook.